A newspaper's network gateway decrypts outgoing HTTPS, strips headers that it does not recognize, and writes request details to a log. Marco is deploying the components that let Claude use the newsroom's photo-library tools and needs to tell the network team what to adjust.

For MCP tunnels in Claude Enterprise, a forward proxy that intercepts TLS can either exempt the tunnel client or inspect all connections. Two header settings apply under both choices:

1. Pass the `anthropic-beta` header unchanged in the requests that `setup`, the setup component, sends to `api.anthropic.com`.
2. Keep the `Authorization` header out of the forward proxy's logs.

Marco asks the team to leave `anthropic-beta` out of the stripping rule for those requests and to exclude `Authorization` from logging. Exempting the tunnel client's relay hostnames would not remove either requirement.